**Briefing: the scope of the tres-upload-tx-header-validation skill**

*What it does.* Within the TRES Finance plugin for Claude Code, tres-upload-tx-header-validation addresses one line of one kind of file: the header row of a CSV used to upload manual transactions or sub-transactions to TRES. It is written for creating that row, correcting it, or checking it, and its description singles out uploads that have already failed with "Missing required column(s): ...".

*What it leaves alone.* The skill limits itself to how the headers are named. The values inside the rows and the steps of the upload workflow are outside its coverage. Its concern with headers is strict, however: sixteen of the seventeen columns, all but `Fiat Value`, must be present in the header row even where a given cell beneath them is empty.

*How requests reach it.* The description offers trigger phrases, which are sample requests that signal the skill should be used. They include "transaction CSV template headers", "validate TRES upload CSV", "missing required columns", "bulk transaction upload failed" and "fix my CSV headers".

*Where other files go.* Three cases are explicitly excluded. A contacts import CSV belongs to the tres-import-contacts skill. A wallet upload CSV belongs to the tres-wallets-upload skill. General CSV parsing that has nothing to do with bulk transaction upload headers should not trigger tres-upload-tx-header-validation either.